`BetaManagedAgentsMCPToolsetParams`, from the `Anthropic\Beta\Agents` namespace of the Claude PHP SDK, is the entry in a Claude Managed Agents agent's `tools:` array that points at an MCP server. It identifies the server by name through `mcpServerName`, not by URL. With `mcpServerName: 'github'`, it refers to the server declared as `name: 'github'` in the same agent's `mcpServers:` array. The agent is created with the beta method `$client->beta->agents->create()`. Writing `::with()` without `type:` requires SDK version 1.0.0 or newer.

```php
use Anthropic\Beta\Agents\BetaManagedAgentsMCPToolsetParams;

// an element of tools: [...]
$mcpTools = BetaManagedAgentsMCPToolsetParams::with(
    mcpServerName: 'github',
);
```